**Reading an empty `default_source_urls`**

`default_source_urls`, on the Compliance API activity `ccr_agent_updated`, lists a Claude Code agent's default repository URLs after an update. An empty array signals that all default repositories were removed when two conditions hold together: "default_source_urls" is listed in `updated_fields`, and `omitted_source_url_count` is 0. Emptiness alone is not enough, since the field is populated only when the update changed the repositories. This excerpt meets both conditions:

```json
{
  "type": "ccr_agent_updated",
  "agent_id": "cagt_01HX...",
  "updated_fields": ["default_source_urls"],
  "default_source_urls": [],
  "omitted_source_url_count": 0
}
```